**No credential argument needed**

To test an admin script for a crossword puzzle app, a developer wrote a wrapper that attaches her bearer token to each request by hand. She wonders whether she'll need a second wrapper for CI.

Neither is needed for the Workload Identity Federation (WIF) endpoints of the Claude Admin API. The SDK and the `ant` CLI send the `org:admin` access token found in `ANTHROPIC_AUTH_TOKEN`, so in Python a bare client is enough:

```python
client = anthropic.Anthropic()

service_accounts = client.organization.service_accounts.list()
```

`ANTHROPIC_API_KEY` must be unset, or the key is used and the token is not. In an automated workload, the SDK and CLI swap the workload's identity token for an access token on their own once the federation environment variables are set; unset both `ANTHROPIC_API_KEY` and `ANTHROPIC_AUTH_TOKEN` there, since they take precedence. A curl workload differs: it performs the exchange itself and keeps the minted token in `ANTHROPIC_AUTH_TOKEN`.